A crop-advisory service for farmers reaches Claude through Claude Platform on AWS. Its infrastructure engineer is scripting the setup of each workspace and has two unfinished steps in the runbook: one to start logging when Anthropic personnel view a workspace's data, and one to stop that logging in a test workspace.

Neither step is needed, and the second isn't possible. The logging is Access Transparency, which records each such view as an `anthropic_access` event. On Claude Platform on AWS it turns on by itself, one workspace at a time, after either of two actions: turning on Enterprise Frontier Safeguards (EFS) for the workspace, or attaching a customer-managed key to it. Once on, it can't be turned off.

The runbook should therefore list which workspaces have EFS or a customer-managed key, since those are the ones where recording starts automatically.